`plan-outreach-sequence` is a skill included in the XO Medtech plugin for Claude. It picks a segment of companies and contacts in an XO Medtech campaign and drafts their first outreach emails for review. The skill is meant for when the user wants to start outreach on a campaign or plan who to contact next.